Setting up testing for a repository, reviewing what was found on a pull request or recent test run, and checking uncommitted work ahead of a pull request are three separate jobs in browser-based QA. The Qlane plugin in the Claude marketplace gives each job its own component, three in total: setup-env handles the setup, bugs handles the review of findings, and test-local-changes handles the local check.